An operations analyst sees a broad access request in her queue that neither she nor her agent wrote, and the agent has a tighter version ready. She asks whether the broad one must be deleted first.

It does not. The NVIDIA OpenShell v0.1.2 policy advisor guide, copied into anthropics/claude-quickstarts, explains that when a sandbox observes a denial it cannot scope to L7 (the application layer), it auto-drafts a broad L4 proposal so the operator has something concrete to look at. These "mechanistic" drafts appear alongside other pending proposals. Submitting a refined L7 proposal for the same `(host, port, binary)` makes the gateway automatically reject the draft with reason "superseded by chunk X". The new submission wins by structural overlap, with no extra cleanup and no `supersedes_chunk_id` needed.